Marisol, a paralegal, installs the Claude app that her firm's IT department told her to get, listed on the App Store as "Claude Intune". She opens it on her iPhone and looks for some way to log in other than her Microsoft work account. Finding none, she wonders whether the installation went wrong.

Nothing is broken. The app is Claude for Intune, the managed version of Claude for iOS for Enterprise plan organizations that use Microsoft Intune, and it signs in with Microsoft only. Other sign-in methods aren't available in it.

She selects "Continue with Microsoft" and signs in. That works once the firm has finished its setup: Anthropic has enabled Microsoft sign-in for the firm's email domains, a Microsoft Entra admin has granted admin consent, and an Intune app-protection policy applies to her. Without such a policy, the app signs her out.